Whether a macOS app embeds Zoom through the Meeting SDK or relies only on a REST `join_url` should be settled ahead of every other preflight check. If the app sits on a wrapper platform (Web, React Native or Electron), additional runtime and bridge checks are required. In the Zoom plugin for Claude, these points belong to step 1, the integration surface check, of the Meeting SDK macOS 5-Minute Preflight Runbook in anthropics/knowledge-work-plugins.